# Annotated transcript: selecting a range of files in a file manager

The blocks below are illustrative calls from Claude Opus 5.5 using the Claude API's computer use tool, `computer_toolset_20260801`. That toolset gives Claude 17 member tools, and your application executes each call.

**Call 1: bring the files into view.**

```json
{
  "type": "tool_use",
  "id": "toolu_01A",
  "name": "scroll",
  "toolset_name": "computer",
  "input": { "coordinate": [640, 420], "scroll_direction": "down", "scroll_amount": 5 }
}
```

Notice the layout. The member goes in `name`, `"toolset_name": "computer"` labels the block, and `input` contains only that member's parameters. No `action` field exists. For `scroll`, the direction is `"up"`, `"down"`, `"left"`, or `"right"`, and `scroll_amount` counts wheel clicks. Leaving out `coordinate` scrolls wherever the cursor is, and an optional `text` carries modifier keys.

**Call 2: read the names.** The user had asked which file in the sidebar ends in "March", so Claude requested `zoom` on that area. Claude turns to `zoom` when small text, such as sidebar file names, tab titles, status-bar text, line numbers, or button labels, is illegible at the screenshot's default resolution. When zooming doesn't happen as expected, ask about one region or element instead of the whole screen.

**Call 3: extend the selection.** After a plain `left_click` on the first file, Claude sends:

```json
{
  "type": "tool_use",
  "id": "toolu_01C",
  "name": "left_click",
  "toolset_name": "computer",
  "input": { "coordinate": [500, 300], "text": "shift" }
}
```

Here `text` names a modifier that stays down for this click only. Accepted values are `shift`, `ctrl`, `alt`, `super` (the Command or Windows key), or a combination joined with `+`, such as `ctrl+shift`. The same input applies to `right_click`, `middle_click`, `double_click`, and `triple_click`, and all of them click at the current cursor position when `coordinate` is absent.